Tail state, meaning content at the end of a Claude API conversation that the harness re-renders every turn, is a Tier 2 (fixable) cause of preserved-thinking breaks. On models such as Claude Mythos 5.1, each `thinking` block's `signature` records every message before it, and the API requires a match when the block is sent back. Rewriting tail state changes a message that was already sent. The append-only form is to add each new version of the state as a new turn and leave the earlier versions untouched.